**Q: My rewritten module prints floats that differ slightly from the legacy output because of a different math library. I assume I should mask those fields in the code-modernization plugin's comparison?**

No, a mask is the wrong tool here. The plugin's `modernize-transform` command keeps masks for fields that legitimately vary, such as timestamps and generated ids. Floating-point numbers that another compiler or math library prints slightly differently get a `tolerance` on that case in `cases.json`, the file listing legacy and new output pairs. The tolerance is either `rel` or `abs`, and it carries a `why`. With it, `scripts/compare.py` compares numbers written with a decimal point or exponent within the tolerance and compares every other byte exactly. The tolerance is listed in the result.